Moving a Claude Fable 5.2 or Claude Mythos 5.2 integration from the Claude API to Amazon Bedrock changes how the model is named. The Claude API uses `claude-fable-5-2` and `claude-mythos-5-2`, while Bedrock takes an inference profile ID, for example `global.anthropic.claude-fable-5-2` for the first model or `global.anthropic.claude-mythos-5-2` for the second. Only one Bedrock endpoint offers these two models, and it is `bedrock-runtime`.